Ending a customer's link and reading customers' usage are two back-end jobs in Claude Platform OAuth linked billing (beta), and they call for different credentials. To pull usage figures, the back end needs an Admin API credential. For an unlink request sent to `auth.claude.com`, it supplies the app's client authentication instead, for example a JWT made for the app's **Expected audience**, which is known as a client assertion.